**Getting a long log to Claude intact**

A very large paste into the VS Code integrated terminal can lose characters before Claude Code ever receives them. Giving Claude a path it can cite in later turns and keeping the transcript easy to read are further goals whenever the input is a whole file or a lengthy log. One method addresses all of these in Claude Code: skip the paste, save the content to a file, and ask Claude to read that file.